**How often am I supposed to re-test effort levels on the Claude API? Once per project, I'd have thought.**

Once per project isn't enough, because two separate events call for a fresh test. The first is adopting a Claude model in your app. The second is tuning a route. In both cases you run an effort sweep, which means sending the same prompt at each effort level and comparing tokens and time.

The reason lies in what effort does. It sets how many tokens Claude spends on a response, and every model is calibrated differently. A level you chose by measuring one model therefore needs measuring again on the next one. Feed the sweep real requests from your app, and read the answers along with the counts.